# Decision guide: which Claude Code setting removes or restricts a skill?

Start from where the skill comes from and what you want gone.

**The skills and workflows bundled with Claude Code.** Set `disableBundledSkills` to `true` in any settings file; while it is unset, bundled skills load. Built-in commands such as `/init` become invisible to the model, though you can still type them. Skills from installed plugins, `.claude/skills/`, and `.claude/commands/` are left alone.

**The `/doctor` command.** It remains typable under `disableBundledSkills`. Hiding it calls for `DISABLE_DOCTOR_COMMAND`.

**One named skill.** Use `skillOverrides`, an object keyed by skill name that any settings file accepts. It hides or collapses the skill in the list Claude sees and in `/` autocomplete, with no edit to `SKILL.md`. Unset, every skill counts as `"on"`.

**A skill from a plugin installed from a marketplace.** Overrides do not reach it, so manage it through `/plugin`.

**Skills enabled for your claude.ai account.** Terminal sessions signed in with that account sync them by default. `"syncClaudeAiSkills": false` ends the download, and Claude Code can move copies already fetched into a `.trash/` folder. Writing `true` is equivalent to leaving the key out. The key works in user, local, or managed settings and `--settings` files.

**Only the shell commands embedded in skills.** Keep the skills and set `disableSkillShellExecution` to `true`. The `` !`...` `` and ` ```! ` blocks in skills and custom commands from user, project, plugin, synced, or additional-directory sources stop running, and `[shell command execution disabled by policy]` takes each one's place. Bundled skills and skills deployed through managed settings are exempt. Unset, inline shell can run.